**Need a grep list. Which `httpx.*` class names go stale for objects returned by `anthropic` Python SDK 1.x?**

Search for four names in `isinstance` checks and type annotations:

| 0.x name | 1.x name |
|---|---|
| `httpx.Response` | `httpx2.Response` |
| `httpx.Request` | `httpx2.Request` |
| `httpx.Headers` | `httpx2.Headers` |
| `httpx.URL` | `httpx2.URL` |

SDK 1.x moved its HTTP layer to `httpx2`, the maintained fork of `httpx`, so the request, response, header and URL objects it gives you are now `httpx2` types with identical attributes. This list applies when you upgrade by editing imports. Change only the matches that describe objects coming from the SDK. If a module also talks to other services through `httpx`, import both packages there and leave the unrelated uses as they are.